**Which Claude Opus 4.x versions are in the current lineup, and do they have smaller context windows than the Opus 5 models?**

Three Opus 4-series models are among the current, recommended Claude models, all Active: Claude Opus 4.8 (`claude-opus-4-8`), Claude Opus 4.7 (`claude-opus-4-7`) and Claude Opus 4.6 (`claude-opus-4-6`). Their limits are not smaller. Each offers a 1M context window and a 128K maximum output, the same figures as Claude Opus 5.6, 5.5 and 5.

The Models API shows this directly. For Claude Opus 4.8, `GET https://api.anthropic.com/v1/models/claude-opus-4-8` returns these fields, among others:

```json
{
  "id": "claude-opus-4-8",
  "display_name": "Claude Opus 4.8",
  "max_input_tokens": 1000000,
  "max_tokens": 128000
}
```